"What can someone actually do if I give them this access level?" Tomás, an engineering manager at a game studio, asks this before every promotion. The role's name tells him little, and the developer who maintains the studio's Rust admin dashboard wants to show the details next to it.

In the Anthropic Rust SDK, the permissions of a role-based access control (RBAC) role have their own resource, nested under roles. The developer calls `client.organization().rbac_roles().permissions().list(PermissionListParams)`. That method sends `GET /v1/organizations/rbac_roles/{rbac_role_id}/permissions`, where `{rbac_role_id}` stands for the role that Tomás is asking about, and awaiting it returns `Page<RbacRolePermission>`.

```rust
// params: PermissionListParams; awaiting yields Page<RbacRolePermission>
client.organization().rbac_roles().permissions().list(params).await
```

With that call behind a details button, Tomás reads the role's permissions before he decides.